Back from a trade show where every keynote praised the same new idea, Fatima, a product manager for warehouse software, wonders whether it deserves a place on her roadmap.

The competitive-brief skill in Anthropic's product-management plugin, found in the anthropics/knowledge-work-plugins repository, separates market trends by the kind of evidence behind them. It defines signals as trends backed by behavioral data, growing investment, regulatory action or customer demand. It defines noise as trends backed only by media hype, conference buzz, or competitor announcements without customer traction.

The word "only" matters for Fatima. Conference buzz alone puts the idea in the noise category, and so would a rival's announcement that no customers have taken up. To treat it as a signal, she would need to find behavioral data, rising investment, action by regulators or demand from customers.